**Some of my tools live on a remote MCP server, and others I wrote myself as a custom SDK MCP server. Does tool search only cover the remote ones? What about Bash?**

It covers both groups. In the Claude Agent SDK, tool search (finding and loading tool definitions on demand) applies to all registered tools, regardless of whether they come from remote MCP servers or from custom SDK MCP servers. Bash is handled differently. The SDK loads core built-in tools such as Bash, Read, and Edit upfront, so the agent has them from the start without searching. Not every built-in tool is in that core group, as some built-in tools load on demand.